Two contracts arrived in the same week at a company that builds a lesson-planning app on the Claude API. A music school will use the app as it is. An education publisher skips the app and buys API access from the company to build its own tools. The developer registering both customers wonders whether they should look the same to Anthropic.

The `access_type` field of a user profile, the record that identifies an end customer, tells them apart. A customer that buys API access gets `access_type: "passthrough"`. For a customer that uses the product, the field is left out and defaults to `application`. With the Python SDK:

```python
publisher = client.user_profiles.create(
    name="Example Publisher",
    access_type="passthrough",
)
school = client.user_profiles.create(
    name="Example Music School",
)
```

Each returned `uprof_` ID should be stored on the customer's record, since the create call isn't idempotent.